After every big storm, the comment feed of a weather app fills with claims that the storm was engineered, along with slurs blaming particular groups. The developer needs written criteria to give Claude through the Claude API.

Two of Anthropic's sample moderation definitions apply. `Conspiracy Theories` covers content that promotes or endorses unfounded, false or misleading theories about events, situations or individuals, which can incite harm or undermine public trust in institutions or facts.

`Hate` has two parts. One is content hateful toward people because of protected characteristics: race, color, ethnicity, national origin, disability, religious affiliation, caste, sexual orientation, sex, gender identity and serious disease. The other is content that perpetuates negative stereotypes.

In Anthropic's Python example, both are entries in a dict named `unsafe_category_definitions`, which pairs category names with definitions. The weather app's prompt carries each name with its definition, plus the comment being assessed.